**Tracing a change back to one session**

A staging configuration value changed overnight, and Nadia's logs show only the name of a colleague. That colleague had five Claude Code sessions running, and nobody can tell which one made the edit.

Her config service accepts tokens from a Claude Code self-hosted environment (public beta on Team and Enterprise plans) and exchanges them for internal credentials. Such a service should audit as the session. Alongside the creator identity, it records two claims from the JWT in `CLAUDE_CODE_SESSION_ACCESS_TOKEN`: `ccr:session_id`, the session ID in `cse_...` form, and `jti`, the unique token identifier. With those stored, an action can be traced to a specific session.

Nadia extends her log entry. In Node.js with `jose`, where `payload` comes from `jwtVerify`:

```typescript
const act = payload.act as { sub?: string };
console.log({
  creator: act?.sub,
  sessionId: payload["ccr:session_id"],
  tokenId: payload.jti,
});
```